**What the SDK browser toolset changes in a URL**

The SDK browser toolset (beta, Python and TypeScript) makes three edits to tab URLs, download URLs and the URL that `navigate` returns. Line breaks and other control characters become spaces, the ends are trimmed, and the URL is cut at 4,096 characters. No parsing takes place. A username or password, the path of a `file:` URL and the contents of a `data:` URL therefore reach Claude the way your driver wrote them.